The completion badge for Teaching AI Fluency, a Claude Academy course, is added to a learner's account once that learner passes the final quiz. Passing means scoring 80% or higher on the quiz's 12 questions. After the badge has been added, the learner can view it in the account and share a verifiable link to it.